**Q: A classmate told me the clinic plugin lists 30 days for every federal civil appeal, no matter who the parties are. Is that so? And what about serving the complaint?**

Your classmate missed an exception. The federal table in the Illinois plausibility-bands file of Anthropic's Claude for Law School Clinics plugin puts a federal civil notice of appeal at about 30 days after entry of judgment under FRAP 4(a)(1)(A), but at 60 days if the United States is a party. Service of process under Rule 4 is listed at 90 days after the complaint is filed, citing FRCP 4(m), and the note adds that the court may extend it. The file treats such ranges as plausibility windows, not holdings, and its citations need verifying unless they have been replaced.